"I already edited the project metadata, so why does the nightly build still run on the old interpreter?" asks the maintainer of a museum audio-guide script generator that calls Claude. She is adopting the `anthropic` Python SDK 1.x, which requires Python 3.10 or newer, and she changed only one line.

A Python 3.9 floor can be declared or tested in several places, and each one needs raising to 3.10 or later:

- `requires-python = ">=3.9"` in the project metadata
- trove classifiers, the package's metadata labels
- a `3.9` entry in the CI matrix
- tox or nox environments
- a `python:3.9` base image

Raising the floor is a deliberate decision for the project's owners, so the floor bump and the CI-matrix edit belong in their own change. While the project stays on 3.9, `pip` keeps resolving the last 0.x release of the SDK.